**`client.beta.compliance.review.notices.list` (Anthropic Python SDK, beta)**

`client.beta.compliance.review.notices.list(**params)` lists compliance review notices. The call sends GET /v1/compliance/review/notices and returns a `SyncPageCursor[BetaComplianceReviewNotice]`, a page type whose items are `BetaComplianceReviewNotice` objects. The method belongs to the SDK's `beta` namespace. It is also the single method on the `notices` resource, which offers no `retrieve`, `create`, `update` or `delete`.

```python
# client is an Anthropic Python SDK client; params holds the request parameters
notices = client.beta.compliance.review.notices.list(**params)
# -> SyncPageCursor[BetaComplianceReviewNotice]
```